With sandbox nodes already labeled and tainted, the developer of an invoice-matching agent for a plumbing wholesaler needs to tell Kubernetes which runtime the sandboxes use and where they go. The nodes can't run gVisor or Kata, so self-hosted Claude Managed Agents will use `runc`, the standard container runtime, which shares the node's kernel with agents' commands.

A RuntimeClass makes both choices. The developer saves this as `runc.yaml`:

```yaml
apiVersion: node.k8s.io/v1
kind: RuntimeClass
metadata:
  name: runc
handler: runc
scheduling:
  nodeSelector:
    cma.anthropic.com/sandbox-node: "true"
  tolerations:
    - key: cma.anthropic.com/sandbox-node
      operator: Equal
      value: "true"
      effect: NoSchedule
```

Then it is applied:

```bash
kubectl apply -f runc.yaml
```

The `scheduling` block has to stay. If it is dropped, sandboxes can end up next to the wholesaler's other workloads, and under `runc` a kernel flaw can give an agent control of the node and every pod there.